**Q: Sales just sent over an NDA with a five-year term, and it's missing one of the usual exclusions. Nothing else looks alarming. Where would the triage-nda skill put something like that?**

It would most likely land in YELLOW, which means counsel review is needed. The `triage-nda` skill in Anthropic's legal plugin (knowledge-work-plugins repository) assigns YELLOW when an NDA is not fundamentally problematic but has one or more listed issues. These include a term longer than standard but within market range (for example, 5 years for the agreement term or 7 years for survival) and one missing standard carveout, or exclusion, that could be added without difficulty. A definition of confidential information that is broader than preferred but not unreasonable also qualifies, as does a residuals clause narrowly scoped to unaided memory. Missing critical carveouts, especially independent development or legal compulsion, trigger RED instead.